**Planning note: estimating a code execution upgrade across several services**

A team has three services that give Claude the code execution tool, which runs code in an Anthropic-hosted sandbox. Each service pins a version through the tool's `type` string. The effort depends on which version a service starts from.

*Service A uses `code_execution_20250825`, and Service B uses `code_execution_20260120`.* Both are current versions, alongside the latest one, `code_execution_20260521`. Bringing either service to the latest version means replacing the `type` string and nothing more, because the three current versions return identical response block types.

```diff
- "type": "code_execution_20260120"
+ "type": "code_execution_20260521"
```

*Service C uses the legacy, Python-only `code_execution_20250522`.* The request edit is equally short:

```diff
- "type": "code_execution_20250522"
+ "type": "code_execution_20250825"
```

Service C also sends the beta header `code-execution-2025-05-22`, which belonged to the legacy tool. Versions from `code_execution_20250825` onward require no beta header.

The Python work that Service C hands to Claude needs no budgeted time. The upgrade is backward compatible: existing Python code execution runs exactly as before, and Python-only workflows can stay unchanged. One task does need scheduling if Service C parses responses programmatically. The block types in the response change when leaving the legacy version, so its response handling must be reviewed.

| Service | Request edit | Parser review |
| --- | --- | --- |
| A | `type` string | Not needed |
| B | `type` string | Not needed |
| C | `type` string; beta header no longer required | Needed if responses are parsed in code |